Keeping a research plan coherent after a small change takes three actions in the problem selection workflow of Anthropic's Bio-Research plugin. The one document affected is revised, with an adjustment to the parameter strategy as the given example. The change is then examined for effects downstream, and the integration document is brought up to date. This sequence is the minor refinement branch of the iteration protocol in the scientific-problem-selection skill's Meta-Framework.